An engineering manager wants to know how much calendar time to set aside for a developer who will follow the standards work on file-like access for AI agents. She is about to create a recurring invite for the whole year.

The charter of the Model Context Protocol (MCP) Filesystems Working Group, which brings filesystem semantics to MCP Resources, names one meeting: a Working Session, held biweekly and lasting 60 minutes. Its purpose is technical discussion and proposal review.

She should hold off on locking that in, because the cadence is provisional. It is subject to change once the first working session sets it. A biweekly hour works as a planning estimate, and she can confirm the real schedule after that first session. Meeting logistics and scheduling are decided by the WG Leads.